A developer on an invoice-processing service runs Claude API calls on her laptop and will soon run them in CI, where her company has an identity provider. She wonders whether pasting one secret everywhere is her only choice.

Claude Platform's authentication methods include CLI sign-in, Workload Identity Federation, App Attest and API keys. For local development, signing in with the `ant` CLI is recommended:

```bash
ant auth login
```

A browser opens, and afterward the SDK and CLI use those credentials automatically unless `ANTHROPIC_API_KEY` is set. For code running in CI or on a server with an identity provider, Workload Identity Federation is the method to set up instead, which fits her pipeline. An API key works through an environment variable that the SDK and CLI read:

```bash
export ANTHROPIC_API_KEY="sk-ant-..."
```

The Authentication guide at https://platform.claude.com/docs/en/manage-claude/authentication compares all four methods, including App Attest.